`anthropic-beta: invalid-beta-name` is a request header that names no valid beta, and the Claude API answers it with HTTP status `400`. The `anthropic-beta` header is meant to carry the documented names of experimental features. The response body in this example reads:

```json
{
  "type": "error",
  "error": {
    "type": "invalid_request_error",
    "message": "Unexpected value(s) `invalid-beta-name` for the `anthropic-beta` header. Please consult our documentation at platform.claude.com/docs or try again without the header."
  },
  "request_id": "req_011CcnGfC9fELffo2EALu4Wd"
}
```

The message repeats the refused value and suggests two ways forward.